**A build that outlives the prompt cache**

A Claude Opus 5.6 coding agent starts a lengthy build, waits for it to finish, and sends its next request only to find that the prompt cache expired in the meantime. Long test runs can lead to the same outcome. For cache expiry during long commands or tests, the recommended remedy on the Claude API is switching to the 1-hour cache.